Finance at a genealogy-research site wants whoever reads a Google Cloud Storage bucket to carry the cost, so a developer is asked to enable Requester Pays across the project. One of those buckets serves customer-owned storage, the Enterprise Frontier Safeguards (beta) feature on Claude Platform that keeps a workspace's Sealed Safety Data in the company's own cloud account.

That bucket has to be excluded. Requester Pays is one of five Google Cloud Storage features that must stay off on it:

- Requester Pays
- soft delete
- a retention policy
- object retention
- a default hold

The bucket's configuration comes from the Terraform file `customer-bucket-setup-gcs.tf`, and altering what that file set up can lose data or end Anthropic's access to the bucket. The developer should skip this bucket in the billing change and in any later rollout of the other four settings.